To find where agentic coding helps most, a team can time its standard tasks before and after implementation, which Anthropic's guide to scaling agentic coding calls task completion time. To see whether feature delivery sped up around the time of adoption, teams that already have established DevOps practices can look at sprint throughput. And the time needed to modernize legacy systems is captured by a third indicator in the guide, migration velocity.